**If my main problem is money coming in, or keeping track of stock, what does the Small Business plugin connect first? And what if I can't name one problem?**

The connector priority matrix in the `smb-onboard` checklist of Anthropic's Small Business plugin pairs each headache with two tool categories and a prove-value recipe, the first real run. Cash flow or invoicing trouble links an accounting ledger first, then payments or point of sale, and runs `cash-flow-snapshot`. Selling online or stock trouble starts with a storefront or point of sale that holds orders and stock, then an accounting ledger, and runs `inventory-planner`. An owner who is general or unsure gets mail first and an accounting ledger second, again with `cash-flow-snapshot`.